**Custom tools in Managed Agents**

In Claude's Managed Agents, `"custom"` is the `type` value that declares a custom tool on the agent. Two event types handle the exchange. `agent.custom_tool_use` events deliver the calls to the application. A `user.custom_tool_result` event is the application's reply to an allowed call. This differs from the Messages API, where definitions go in each request's `tools` parameter and results travel as `tool_result` blocks. Custom tools in Managed Agents are available on all models on the Claude API, Amazon Bedrock, Claude Platform on AWS, and Claude Models on Google Cloud (Anthropic managed).